An IT services consultant refuses to accept a suggested edit to a customer deal unless he can see the old value, the new value and the reason. The crm-autopilot skill in Anthropic's Small Business plugin shows that layout in its worked cleanup example. Every proposed field change appears side by side as current → proposed, names the HubSpot property, and cites the email or meeting behind it. Two proposals from the made-up Acme deal look like this:

- `hs_next_step`: "send pricing" → "wait for legal review sign-off"
- `closedate`: May 15 → June 15

The property `hs_next_step` holds the next step and `closedate` holds the close date. Both proposals point to an Apr 18 email from the contact Sarah Lin, which confirmed the pricing and said signing "should be mid-June." The consultant could check that message himself before approving.